**Q: Which filing risks and attorney questions does the claude-for-legal `comments` skill flag for regulatory comments?**

The skill, part of the regulatory-legal plugin, lists both in the brief it offers to non-lawyers who haven't yet had an attorney review a planned comment or regulator response.

Under what could go wrong, it names adverse admissions, inconsistent prior positions, and coordination-of-comment concerns with trade associations.

For the attorney, it suggests three questions: whether the company should file at all, whether it should file jointly through a trade group, and whether there are positions it should not take. The filing decision itself stays with the attorney.